**MCP Sampling: the general security obligations and their strength**

Sampling is the Model Context Protocol (MCP) feature through which a server asks a client to obtain a completion from a language model. The client keeps control of model access, selection and permissions, and the server needs no API key. The feature is deprecated as of protocol version `2026-07-28`. New implementations SHOULD NOT adopt it, and existing ones SHOULD migrate to integrating directly with LLM provider APIs. It stays in the specification for at least twelve months after that revision's release, and its security rules still describe how existing implementations are expected to behave.

Five considerations apply to sampling whether or not tools are involved. They differ in who carries them and in how binding they are.

| Consideration | Who | Level |
|---|---|---|
| Implement user approval controls | Client | SHOULD |
| Validate message content | Client and server | SHOULD |
| Respect model preference hints | Client | SHOULD |
| Implement rate limiting | Client | SHOULD |
| Handle sensitive data appropriately | Client and server | MUST |

Three of the five fall on the client alone: approval controls, hint handling and rate limiting. The remaining two are shared, so a server is expected to check message content itself even when the client also checks it.

Sensitive data handling is the only MUST in this group. The other four are SHOULD-level recommendations.

The hint rule has a limit. A hint is a server's suggestion of a model or model family, treated as a substring that can match model names. A client SHOULD take hints into account, but they are advisory, and the final choice of model belongs to the client.